A platform engineer set up a list of allowed models for her company's Claude Code users some time ago. Now the Claude Enterprise Owner has enabled a model for the whole organization, but developers say it still doesn't show up in their terminals or editors.

Two controls are working together here. One is the `availableModels` setting in Claude Code's `managed-settings.json`. The other is Claude Enterprise model access, managed in Organization settings > Models, which enables or disables models for the organization and for custom roles. In Claude Code CLI and IDE, members see only models that appear in `availableModels` and are also enabled by their model access settings. A model removed by either one is unavailable.

To give developers the model, she checks that it is in `availableModels` and that model access grants it to those members.